**Keeping a Claude-made widget supplied with new content**

Opening the Claude app while online, once a week at minimum, keeps new content flowing to a home screen widget. Skipping this can cut off what the widget receives from Claude, connected apps, or a scheduled task, though any such task continues until the user deletes it. In Claude for Android, where custom widgets are a beta for Pro, Max, and Ultra plans, a widget in this state may read "Update in Claude."